Whether the stop command changes with the situation depends on how an MCP tunnel (Claude Platform, research preview) was deployed. Under Helm it stays the same for a routine decommission and for a suspected compromise:

```bash
helm uninstall mcp-tunnel -n mcp-tunnel
```

Under Docker Compose, a routine decommission uses plain `docker compose down`, whereas responding to a possible breach adds a timeout of zero:

```bash
docker compose down --timeout 0
```